`ant beta:worker poll` is the command that the host runs directly in the self-hosted sandbox of the MongoDB Atlas cookbook for Claude Managed Agents (anthropics/claude-cookbooks). Whenever this poller claims a work item, it invokes its `--on-work` script, `on-work.sh`. The script uses `docker run` to start a container dedicated to that session, and the container's entrypoint is `ant beta:worker run`. A wrapper named `start.sh` builds the image first and then execs the host poller with `--on-work on-work.sh`.